**I never added the claude-api skill. Why is Claude Code using it?**

*Opened a Python project that imports `anthropic`, and a skill I don't remember installing kicked in. Did a teammate set this up?*

Nobody had to. The `claude-api` skill, which supplies Claude with reference material for the Claude API and its SDKs, is bundled with Claude Code and needs no installation there. It turns on automatically in your situation because the project already imports an Anthropic SDK. Asking Claude to help build something with the Claude API also activates it. When you want to call it up yourself instead of waiting for a trigger, type:

```text
/claude-api
```